A legal-document startup runs a small service that receives alerts from Anthropic. One morning a message arrives about the company's storage bucket, carrying little more than an ID. The developer wants to know the bucket's condition.

The alert comes from organization webhooks (beta, Claude API). Its type is `external_storage.failed` or `external_storage.recovered`, the two events about buckets used as customer-owned storage. The event gives no cause, so the handler returns `2xx` first and then fetches the bucket through the Admin API, putting the event's `data.id` in the path:

```http
GET /v1/organizations/external_storage/estrg_01SDCCSbTxrXDpWc1phhtcfK
anthropic-beta: efs-2026-10-01
```

The general form is `GET /v1/organizations/external_storage/{external_storage_id}`. Authenticate with an Admin API key or an access token with the `org:admin` scope, and include the `anthropic-beta: efs-2026-10-01` header. The same lookup follows both event types.